# Troubleshooting: Claude Code won't edit a file

Claude Code's Edit tool replaces an `old_string` with a `new_string` by exact match, once its read-before-edit, match, and uniqueness checks pass. Match your symptom to a cause below.

**The path is refused outright, even for a new file.** A `Read` deny rule matches the path. The Edit tool applies this refusal before its other checks, and it also blocks creating a file there.

**The text looks right but isn't found.** Compare tabs, spaces, and indentation. A single differing whitespace character keeps `old_string` from matching.

**The text is found several times.** The string must appear exactly once. Claude fixes this with a longer string that includes surrounding context, or with `replace_all: true` when every occurrence should change.

**Claude is told to run `p4 edit` first.** `CLAUDE_CODE_PERFORCE_MODE` is set to `1` and the file is read-only. In that mode Edit, Write, and NotebookEdit refuse to change read-only files, which keeps them from being overwritten in a Perforce workspace.

**The file is refused because of its encoding.** Edit, Write, and NotebookEdit won't change a file that is invalid UTF-8 and has no little-endian UTF-16 byte-order mark. This covers binary files, UTF-8 containing an invalid byte sequence, and non-ASCII text saved in a legacy encoding such as Windows-1252 or Shift-JIS. The error message gives Claude two options: make the change through a shell command that preserves the encoding, or ask you about converting the file to UTF-8. Deleting the file and recreating it with Write also works, but the new file is UTF-8 and the original encoding is gone.